A portfolio planner at a bank's technology office must put delivery dates on three AI agent requests: a research helper for staff, a chatbot for customers, and a tool that would execute trades. He suspects they shouldn't all get the same estimate.

Anthropic's financial services guide to building autonomous AI agents says to scope a project by first categorizing the use case, and it gives a timeline for each risk category:

- Low-risk internal agent, such as a research assistant or back-office automation: 4-5 months.
- Medium-risk customer-facing agent, such as a service chatbot or account opening: 6-9 months.
- High-risk trading or advisory agent, such as portfolio management or trade execution: 9-12 months.

By those ranges, he would plan 4-5 months for the research helper, 6-9 for the chatbot and 9-12 for the trade execution tool.